A technical writer at a software company produces release summaries in a strict house format. For each one, she gives Claude the same long set of instructions, a reference template, and a description of a small script her team uses to tidy the output. She wants that material bundled once instead of reassembled each time.

Skills are the fit. A Skill is a folder of instructions, scripts and resources that Claude loads dynamically to improve performance on specialized tasks. Her formatting rules are the instructions, the tidying script is a script, and the template is a resource, so all three kinds of material belong in such a folder. Skills are among the key features that Claude Enterprise users should understand, alongside Projects, Artifacts and Enterprise Search.